Two tickets reach a pharmacy software company's support queue on the same morning. Lucía says every request in her terminal fails. Dmitri says a pop-up stops him from coding in the desktop app. The company has the HIPAA configuration, the Claude Enterprise setting for organizations that handle protected health information under a Business Associate Agreement with Anthropic.

Both symptoms match an outdated app, since Anthropic's servers reject versions below the minimum for these organizations. On an older Claude Code, each request fails with an `API Error` that names the minimum version and the version the developer is on. On an older Claude Desktop, an **Update required** dialog says to update Claude Desktop to continue using the **Code** tab.

The fix is updating: Claude Code v2.1.285 or later, Claude Desktop v2.19675.0 or later. Anthropic raises the minimum over time.